Asking for a written description of a photographed diagram fits a model that reads images and text and answers in text. Asking for a new image does not, because text is the only output type. Those input and output types describe Claude Opus 4.5, a deprecated model. Two size limits apply to it as well: a response on the synchronous Messages API is capped at 64K tokens, and the context window holds 200K tokens, which corresponds to roughly 150k words.